Try it is a view in Claude 3D Builds (beta, on Pro, Max, and Ultra plans) that places a design in a scene with simulated physics, where a person can interact with it and see how it might behave before making it. New designs include the view. The simulation is an estimate, and a design that passes can still fail. Anything that could hurt someone if it fails should be reviewed by a qualified person.